While writing a switch statement for a dashboard, a backend engineer at a retailer needs the full list of things that can happen to an administrator's sign-off on a security safeguard. He has been guessing from the few examples he has seen.

The list is fixed. In the Compliance API feed (`GET /v1/compliance/activities`), the `org_security_control_attestation_updated` activity describes an attestation, meaning an administrator's statement about a security control. Its `action` field takes one of six values: `attested`, `changed`, `cleared`, `lapsed`, `renewed` or `unspecified`.

For the first and last steps an administrator can take, `attested` means an attestation was recorded for a control that had none, and `cleared` means an administrator removed it. The value `unspecified` is not used, and no activity is recorded with it, so his dashboard needs no label for real events of that kind.